How do you give an agent its task when Claude Managed Agents runs on your own server? Write the task out as a message and send it to the session in a `user.message` event. This replaces session outcomes, a hosted-service feature that the self-hosted server lacks. Client code carried over from the hosted service that still defines an outcome receives a `400` error and needs to be changed.